**Q: Someone told me the CopilotKit finance assistant in claude-quickstarts has all its web tools switched off for safety. So it can't look up today's rates?**

Only one of the two web tools is off. The quickstart disables `web_fetch`, the tool that retrieves URLs, and keeps `web_search` on so that the agent can look up current rates and limits.

Its README gives two reasons for disabling `web_fetch`. It says that fetching arbitrary URLs is "the classic path for injected instructions to reach the model", and that the tool has no domain allowlist. The choice is part of limiting what the Claude Managed Agent can do, given that the app's chat endpoint has no auth.